# What goes in the next request: a comparison for Claude tool loops

An application that gives Claude tools through the Messages API sometimes receives something other than a clean call and a clean result. Four such situations each lead to a specific follow-up request. A client tool is one that your own code runs, while a server tool, such as web search, is handled on the API side.

| Situation | Next request |
| --- | --- |
| Response cut off at the `max_tokens` limit during tool use | The same request with a larger `max_tokens` |
| `stop_reason` is `pause_turn`, possible with server tools | The paused response passed back as-is |
| A client tool throws while running | A `tool_result` with the error message and `"is_error": true` |
| Your code finds the call invalid, such as a missing required parameter | A `tool_result` stating the problem and `"is_error": true` |

The first two rows are driven by the stop reason, and they differ in kind: one is a retry and the other is a continuation. The last two rows share a mechanism, the error flag on a `tool_result` block.

For a tool that throws, the `user` message links the error to the call through `tool_use_id`:

```json
{
  "role": "user",
  "content": [
    {
      "type": "tool_result",
      "tool_use_id": "toolu_01A09q90qw90lq917835lq9",
      "content": "ConnectionError: the weather service API is not available (HTTP 500)",
      "is_error": true
    }
  ]
}
```

For an invalid call, the stated error gives Claude what it needs to attempt the call again with corrections. Such calls usually trace back to Claude having too little information about the tool, which fuller `description` values address during development.